**Should I wait for `Anthropic.Bedrock` 13.0.0 to see the new license?**

*I understood that the Claude C# packages go Apache at version 13, but our `Anthropic.Bedrock` reference is nowhere near that number.*

Version 13.0.0 applies only to the main `Anthropic` package. That is its first release on API version `2026-10-21` and its first under the Apache License, Version 2.0. The other C# packages change license at their own version 1.0.0: `Anthropic.Bedrock`, `Anthropic.Vertex`, `Anthropic.Foundry`, `Anthropic.Aws`, `Anthropic.GoogleCloud`, and `Anthropic.Mcp`. Earlier versions remain under the MIT License.

Version 1.0.0 of those packages needs `Anthropic` 13.0.0, so move them in the same upgrade. For you, that means `Anthropic` 13.0.0 together with `Anthropic.Bedrock` 1.0.0, both under Apache 2.0.